**Briefing: which object handles each raw data task in the Zoom Windows Meeting SDK**

Raw data work in the Zoom Windows Meeting SDK is spread over four objects, as the Zoom plugin's raw video capture guide shows.

The **video helper** (`videoHelper`) manages subscriptions. Camera video typically reaches the app at around 30 fps at 720p or 1080p, and at about 15–30 fps below that. The same helper captures a screen share with `videoHelper->subscribe(userId, RAW_DATA_TYPE_SHARE)`. Shared content is separate from camera video, yet it is delivered to the same `IZoomSDKRendererDelegate::onRawDataFrameReceived()` callback.

The **audio helper** covers sound, which comes as PCM through its own callbacks. `GetAudioRawdataHelper()` returns an `IZoomSDKAudioRawDataHelper*`, and `audioHelper->subscribe(audioDelegate)` registers an instance of a class derived from `IZoomSDKAudioRawDataDelegate`.

The **video controller**, an `IMeetingVideoController` fetched with `meetingService->GetMeetingVideoController()`, governs alpha channel mode, the background-mask feature for hosts with a raw streaming token. An app first asks `CanEnableAlphaChannelMode()`, then calls `EnableAlphaChannelMode(true)` and compares the result with `SDKERR_SUCCESS`. The current state comes from `IsAlphaChannelModeEnabled()`.

The **recording controller** (`recordingCtrl`) ends raw recording. Stopping video capture involves both it and the video helper, in this order and only when each pointer is non-null:

```cpp
if (videoHelper) {
    videoHelper->unSubscribe(userId, RAW_DATA_TYPE_VIDEO);
}
if (recordingCtrl) {
    recordingCtrl->StopRawRecording();
}
```